Before publishing her Claude Code plugin, Amara has been reading through the hooks file by eye, hunting for paths that might break on a folder name containing a space.

The `claude plugin validate` command, run in her shell, does this check. It warns when a plugin path variable such as `${CLAUDE_PLUGIN_ROOT}`, the absolute path of the installed plugin, is left outside quotes in a shell-form command in a hooks file. A shell-form command is one that is passed to a shell, where an unquoted path with spaces doesn't stay one word.

The text `${CLAUDE_PLUGIN_ROOT}/scripts/process.sh` draws the warning, and writing it as `"${CLAUDE_PLUGIN_ROOT}"/scripts/process.sh` fixes it. There is one exception: the validator doesn't warn about a hook that sets `shell` to `"powershell"`.